**I consult for two clients. One is on Claude Enterprise, the other uses a Claude Console organization. Can I build a single cost-allocation approach and reuse it for both?**

Plan on two approaches, because the tool depends on the type of organization.

For the Claude Enterprise client, use project tags, which are in beta. These are labels on claude.ai projects, such as `cost_code` set to `CC-2075`, that classify usage and cost by the codes the organization already uses.

For the Claude Console client, project tags don't apply, since they are for Claude Enterprise organizations. Break that client's cost down by workspace with the Usage and Cost Analytics API. The unit of grouping differs as a result: tagged projects in one case, workspaces in the other.